**Q: Our team uses Claude on Google Cloud's Agent Platform. Is there an API call to switch on our own encryption key or storage bucket for a project, or to swap one later?**

Yes. The Claude API has a beta endpoint for this, called Update Google-Managed Project Data Controls:

```
POST /v1/organizations/providers/google/projects/{project_number}/data_controls
```

One call can turn a data control on or off for a Google Cloud project, or change the key or bucket that is set for a region. The two controls are `cmek` (customer-managed encryption key) and `storage` (customer-owned storage). The update is partial: controls and regions that you leave out of the request stay as they are, so you send only what should change. Your organization must already have proved that it owns the project.